**Q: What's a good way to verify figures from Claude Tag before I forward them to my team?**

Claude Tag (`@Claude` in Slack) can give an answer that is wrong or incomplete while sounding sure, so do two things before you share or act on a result. First, check the source links it posted. Second, ask it to show its work with a follow-up such as "which channels did you search?" or "show me the query you ran".

For numbers and facts that matter, build the check into the original request by adding "include the source for every figure" or "show me the query". For example:

```
@Claude count last month's bug reports and include the source for every figure
```